**Making sure every tenant message gets handled**

A repair app built on Claude API structured outputs should act only on finished tickets and pass the rest to a manager. In Python, it tries a limit of 4000, allows one retry at 16000 for a truncated reply, and branches on `stop_reason`. The last two calls below are app-defined functions. Rate limit errors and other API errors fall outside this code and must be handled too, or a message could be lost.

```python
import json
import anthropic

client = anthropic.Anthropic()
message = "I'm in apartment 4B, and the pipe under my kitchen sink is leaking."
schema = {
    "type": "object",
    "properties": {"unit": {"type": "string"}, "urgent": {"type": "boolean"}},
    "required": ["unit", "urgent"],
    "additionalProperties": False,
}

for limit in (4000, 16000):
    response = client.messages.create(
        model="claude-opus-5",
        max_tokens=limit,
        messages=[{
            "role": "user",
            "content": f"Write a repair ticket for this message: {message}",
        }],
        output_config={"format": {"type": "json_schema", "schema": schema}},
    )
    if response.stop_reason != "max_tokens":
        break

if response.stop_reason == "end_turn":
    send_worker(json.loads(next(b.text for b in response.content if b.type == "text")))
else:
    send_to_manager(message)
```